Dmitri, an endpoint engineer at a publisher, is sketching a script that would push his company's security agent into Claude Cowork's sandbox whenever someone starts working. He wonders how to time it and how to be sure that the file is genuine.

Claude Desktop handles both steps through the endpoint detection and response (EDR) sensor integration, in beta for Team and Enterprise plans. Each time the local Cowork virtual machine (VM) starts, Claude Desktop copies the vendor's sensor package into the VM and checks its signature against the approved key of the vendor that the admin named. When the signature is valid, Claude runs the vendor's install script inside the VM, at most once per VM start. If the setting isn't set, nothing is installed, so Dmitri's job is to deploy the setting through device management, following his vendor's setup guidance.